**Webinar practice sessions and Zoom RTMS**

Practice sessions in Zoom webinars are not documented for RTMS support, according to the RTMS troubleshooting guide in the partner-built Zoom plugin. This is the cause the guide gives when a practice session does not trigger RTMS. Events are expected once the webinar goes live to attendees, not during practice. The same entry adds that webinar Q&A and Polls data are not exposed via RTMS.